A university lab's systems administrator, Tomasz, hands out app settings from a server that Claude Desktop contacts for its configuration. He added the path to a Google service-account file there, yet researchers report that nothing changes until they approve it. That behavior is intended in Claude Desktop on 3P with Google Cloud's Agent Platform. The key `inferenceVertexCredentialsFile` is consent-required: a value that a bootstrap server delivers applies only after the user approves it, unless machine-scoped device management set that server's address. The `trustBootstrapDelivery` key overrides that default.

Tomasz can remove the approval step in several ways. He can set the bootstrap server's address through machine-scoped device management, override the default with `trustBootstrapDelivery`, or put the path in an MDM profile, the local configuration file or the Enterprise Admin Console, where a value needs no approval.